A property management agent handles its first request fine, then gets a 400 error as soon as it returns a lookup result. The developer's history code shortens Claude's reasoning text and writes it into new dictionaries before resending.

That rewriting is the cause. On the Claude API, thinking blocks are the content blocks holding Claude's reasoning. If a tool loop edits or rebuilds them before sending them back, the API responds with a 400 error. Trimming the text is an edit, and constructing fresh blocks is a rebuild.

The Python fix, in a loop using adaptive thinking with a model such as claude-opus-5-6, is to return the response as received:

```python
# Send the response back whole, thinking blocks included
messages.append({"role": "assistant", "content": response.content})
```

The user message with tool results follows that line. A shortened version of the reasoning can go to the developer's logs while `messages` keeps the original.